While a long research job runs in the background of her Claude Code session, game developer Noor keeps working at the prompt. She would like a quick glance at its status without typing a command each time.

Claude Code already shows one. As long as a dynamic workflow (a script that orchestrates many subagents in the background) is running, a one-line progress summary appears in the task panel below the input box. Noor can simply read that line. To see more, she presses the down arrow to focus the summary and then Enter to expand it.

The task panel is an alternative to running `/workflows`, the command that opens the run's progress view and shows each phase with its agent count. Both let her watch a run such as `/deep-research` while the session stays free.